# How to poll the Compliance API for newly created remote sessions

Remote sessions are Cowork sessions running in cloud environments that Anthropic manages. `GET /v1/compliance/apps/sessions/remote` lists them across the organizations a key may read, taking the `anthropic-version` header and, optionally, `x-api-key`.

1. Choose a lower bound with `created_at.gte` or `created_at.gt`, in RFC 3339 format. `created_at.lt` and `created_at.lte` add an upper bound when one is wanted.
2. Set that lower bound well before the moment the previous poll began. A session can enter the list some time after its `created_at`, behind sessions that were already returned, so windows that merely touch will miss it.
3. Deduplicate by `id`, since overlapping windows return some sessions twice.
4. Read every page, sending `next_page` back as `page` until it is null.

This Python function uses plain HTTP through `requests`. The caller supplies the base URL, the headers and the set of IDs already seen.

```python
import requests

def poll(base_url, headers, window_start, seen):
    params = {"created_at.gte": window_start, "limit": 500}
    while True:
        r = requests.get(
            f"{base_url}/v1/compliance/apps/sessions/remote",
            headers=headers,
            params=params,
        )
        r.raise_for_status()
        body = r.json()
        for session in body["data"]:
            if session["id"] not in seen:
                seen.add(session["id"])
                yield session
        if body["next_page"] is None:
            return
        params["page"] = body["next_page"]
```

The code asks for 500 sessions per page, the maximum; the default is 100 and the minimum is 1. It never inspects the page token, whose format is opaque and may change without notice, and it never tries to step backward, because pagination runs forward only.

An overlap reduces misses without eliminating them: it does not cover every late-arriving session. To list those as well, send the request with the time filters omitted.